Customers give a tailoring shop's assistant their sleeve, chest and inseam measurements at the start of an order. Weeks later, after the app has condensed the chat, the assistant has to ask for them again because the summary left them out.

The app uses compaction on demand, a beta feature of the Claude API in which Claude writes a summary of older turns when the application sends the `compact-2026-09-04` header and the top-level `compaction` parameter. When the default summary drops something that a later turn needs, the fix is to write your own summarization prompt.

A custom prompt replaces the default one. It is not added on top, so it has to describe the whole summary. For the tailor, that could read: "Summarize this order. List every measurement with its unit, the chosen fabric and any fitting dates."